Aiko, a technical writer, has just moved to a new laptop. Her Claude Code warning rules worked on the old machine, but now she gets error messages about failed imports and doesn't know where to begin.

Her rules run through hookify, Anthropic's plugin that creates custom hooks from markdown configuration files. Hookify requires Python 3.7+, and its README recommends two checks for import errors. The first is to ensure that Python 3 is available, which this command shows:

```bash
python3 --version
```

The second is to check that the hookify plugin is installed. A fresh laptop could be missing either piece, so Aiko goes through both in order. Hunting for extra packages is unnecessary, since hookify has no external dependencies and uses only the Python standard library.